**Single-player and multiplayer AI: two ways a team can work with agents**

Claude Academy's course "Building effective human-agent teams" includes a lesson titled "Why multiplayer AI matters." The lesson has two aims: to explain how work changes when a team moves from single-player AI to multiplayer AI, and to identify the specific team norms that help multiplayer agents support a team effectively. It illustrates the shift with a made-up group, the Lantern team, which is about to launch a health tracker app and has so far used AI only in single-player mode.

*Single-player AI* means that each member of a team uses AI on their own. The course compares it to putting on a super suit at work. Whoever wears the suit gets through their own tasks faster. The drawback is that information can easily become siloed, meaning it stays with one person and out of view of everyone else on the team.

*Multiplayer AI* moves the work into a shared space. Humans and AI agents on the team operate side by side and draw on shared context, rather than each person working with AI alone.

The difference shows up in ordinary requests. Suppose someone asks AI to summarize the decisions from a meeting, or to update the calendar. In multiplayer AI, every human and every agent in the shared space can see it. The course sums up the change in the heading "From super suit to shared room": single-player AI speeds up an individual, while multiplayer AI gives the people and agents on a team the same context to work from.